Four source identities lead to the same IAM role on a customer-held Enterprise Frontier Safeguards (EFS) S3 bucket: `anthropic-efs-maint-manifest`, `anthropic-efs-maint-rewrite`, `anthropic-efs-maint-reclaim` and `anthropic-efs-maint-backstop`. A session under any of them can use `s3:GetObject`, `s3:GetObjectVersion`, `s3:PutObject`, `s3:DeleteObject`, `s3:AbortMultipartUpload` and `s3:ListMultipartUploadParts` in `slab/`, `media/` and `slab-manifest/`, including their counterparts under `safeguards-data/`. Deletes made this way are soft, and no object version is removed. The role is the maintenance role of Anthropic's CloudFormation template, `anthropic-efs-${RoleDigest}-maintenance`, where RoleDigest is the stack's 20-character value.